A unit test in a trip-budget calculator asserts that short-lived cache writes are zero, since every cache marker in the code asks for a one-hour lifetime. It passes on simple questions and fails whenever Claude looks up exchange rates on the web or runs code.

The test's assumption is wrong, and the markers are fine. When a Claude API request has at least one `cache_control` marker and Claude uses a server tool such as web search, web fetch or code execution, the API adds its own breakpoint on the tool result before the next loop iteration. That automatic breakpoint always uses the default 5-minute TTL (time to live), whatever TTL the developer's markers specify.

Those writes are reported in the response `usage` under `cache_creation.ephemeral_5m_input_tokens`. The test should allow a nonzero value there on requests that involve server tools.